Silence on screen doesn't prove that an agent wrote nothing. During a long agentic turn, Claude Fable 5.2 reports its findings and next steps between tool calls, but those notes don't come back as `text` blocks, so an interface limited to `text` misses them. They are progress-update `thinking` blocks, and they carry empty text while `thinking.display` stays at its default of `"omitted"`. Verifying that the client receives them is the first diagnostic step.